Handing a hard turn from Claude Opus 5.6 to Claude Fable 5.2 leaves the earlier reasoning out of that request, and so does handing it to Claude Mythos 5.2, Claude Sonnet 5.6 or any other model. The Claude API treats these moves as downgrades, because the new model cannot read the replayed `thinking` blocks. Leaving Claude Sonnet 5.6 has the same cost, with a single exception. The one destination that reads its blocks and preserves the reasoning is Claude Opus 5.6.